**Q: I thought the Anthropic SDK only traced message calls. Do things like listing models or uploading a file show up in OpenTelemetry too?**

They do. Some methods have their own specifically defined spans, such as `anthropic.messages.create` or `anthropic.sessions.<method>`. Every other SDK method that sends a request emits a span following the pattern `anthropic.<resources>.<method>`. Listing models gives `anthropic.models.list`, and uploading a file gives `anthropic.files.upload`.

These spans come from the SDK, have the kind `CLIENT`, and have no children, so don't expect a Claude API span nested below them. The parent is the span that is current in your application when it calls the method. With no current span, the span has no parent.